A developer at an aquarium-supply shop is writing a strict proxy for a product-advice agent. It will accept only listed request fields and headers, and the developer needs to know what the server adds without being asked.

On the `anthropic` provider, a self-hosted Claude Managed Agents server asks for server-side fallback by default. The switch is `inference.model_fallback` (`CMA_INFERENCE__MODEL_FALLBACK`), which defaults to `true` and applies only to `anthropic`. While it is on, model calls carry a `fallbacks` field and this header:

```
anthropic-beta: server-side-fallback-2026-07-01
```

A proxy named in `ANTHROPIC_BASE_URL` might reject either one. If it answers with a `400` or a `422`, the server sends the call again without them. The shop can add both to the proxy's accepted list, or set `inference.model_fallback` to `false` so that calls stop asking for fallback.